An administrator may ask who can cut off Anthropic's access to the key that encrypts some of an organization's stored Claude data. When the organization made that key in its own Azure Key Vault, Google Cloud KMS, or AWS KMS, the organization can. It is likewise able to audit the key's use and to rotate it, because control never leaves the customer. The feature that works this way is customer-managed encryption keys (CMEK).